The technical checks in the `/seo-audit` skill of Anthropic's marketing plugin cover broken links (internal and external 404s and redirect chains), HTTPS (a secure connection and mixed-content issues) and indexation (pages that should be indexed but may not be, plus duplicate-content risks). They also cover Core Web Vitals signals, namely the LCP, FID/INP and CLS indicators, which the skill bases on observable page behavior.